Changing a plugin marketplace's default installation setting through the Claude API calls for a specific credential. The Update Plugin Marketplace endpoint of the Plugins API (`POST /v1/organizations/plugin_marketplaces/{marketplace_id}`), which only Claude Enterprise organizations can use, accepts an Admin API key. That key has to carry a scope for the request to be accepted, and the scope's name is `write:plugins`.